**Q: I tend to comment my code pretty heavily. Is there anything about comments that reviewers of anthropic-cli are told to push back on?**

There are two things, both listed in the REVIEW.md of anthropics/anthropic-cli, the repository for the `ant` CLI. Reviewers report a comment that restates the code, and they report a comment that runs past three lines on a symbol that is not public. The three-line limit is stated only for non-public symbols, while the rule against restating the code carries no such condition. Either finding is reported as Important, in addition to functional bugs.